Two teams at a bicycle-rental company reach Claude in different ways: the fleet team calls Amazon Bedrock (bedrock-runtime), while the support team is trying out Claude Platform on AWS. Both want their agents to recall which bikes had recurring faults, rather than rediscovering the pattern in every session.

Neither team has to switch. Claude's memory tool stores and retrieves information across conversations in a directory of files, and all three AWS routes support it: Amazon Bedrock, Amazon Bedrock (bedrock-runtime) and Claude Platform on AWS. In each case it works through the Messages API for all models.

Each team enables the `memory` tool and writes a handler that executes Claude's file requests under `/memories`. That handler must validate every path in every command, since a path like `/memories/../../secrets.env` can reach files outside the memory directory.